# The parts of a feedback analysis workbook made by Claude

Qualitative feedback, meaning what users write and say in their own words, is hard to act on while it is scattered across support conversations, NPS (Net Promoter Score) survey responses and interview notes. The Claude app can read all of this material at once, find the themes and pain points that recur across hundreds of comments, and synthesize the results into a data workbook.

The workbook can be an Excel file that organizes feedback by theme. In the prompt, a user can ask for filters, a source label on every item (Intercom, NPS or interview, for example), professional formatting and frozen headers. Such a workbook can contain four parts, each with its own job.

**Theme classification.** This tab lists which feedback received which theme tags. It is the validation layer: the user audits Claude's work here, looks for miscategorized items and spots edge cases before showing findings to stakeholders.

**Trend analysis.** Claude tracks absolute numbers together with rate of change. A complaint that appeared 5 times three months ago and 40 times last month tells a different story than one that has held steady, and the rate of change exposes that difference.

**Quote repository.** For each theme, this tab collects the most representative and compelling quotes. It serves persuasion, such as pitching a roadmap item to leadership or writing a PRD (product requirements document), where user voice matters more than summary statistics.

**Feature request tracker.** Related asks are grouped here so that the team can estimate impact and argue that something deserves prioritization, or that it does not.